A publisher is comparing two system prompts for its manuscript-formatting agent over a month and wants everything else held still. The agent definition lists Anthropic's Word handling and an uploaded house style guide, with nothing said about which edition of either to use.

Both are skills in Claude Managed Agents (beta), and each entry in the `skills` array accepts an optional `version` field. An entry that omits it defaults to `latest`, so these two are equivalent:

```json
{"type": "anthropic", "skill_id": "docx"}
{"type": "anthropic", "skill_id": "docx", "version": "latest"}
```

For a stable comparison, the developer sets `version` to a specific version in place of `latest`, which pins the skill there. The field applies to Anthropic pre-built skills and to custom skills alike, so both the `docx` entry and the style-guide entry can be pinned for the month.